The dcf-model skill in Anthropic's anthropics/financial-services repository, which builds discounted cash flow (DCF) models for equity valuation, has two minimum inputs. One is a company identifier, given as either a ticker symbol or a company name. The other is a set of growth assumptions, meaning revenue growth rates for the projection period. A user who does not want to supply those rates can say "use consensus" instead.